**Questions before deploying an agent on Claude Managed Agents**

These answers concern Claude Managed Agents, which is in beta under the header `managed-agents-2026-04-01`.

*Our MCP server is old and supports only SSE. Must we rewrite it first?*
No. SSE is a deprecated MCP transport, and streamable HTTP is the one that servers should support. Claude Managed Agents nevertheless falls back automatically for SSE-only servers, so yours keeps working.

*One of our MCP servers is private. Can the agent use it?*
Yes, by way of MCP tunnels. Two server types are supported: remote MCP servers exposing an HTTP endpoint, and private servers reached through a tunnel.

*We chose a `self_hosted` environment. Do we write the worker ourselves?*
Prebuilt workers are available to drive it. On the command line they have flags under `ant beta:worker`. They also have environment variables, filesystem paths and helper options in the SDKs.

*Can we add system-level context partway through a session?*
The `system.message` event does this by appending privileged context at the system level. Its effect is not limited to one turn: it applies to the turn that it accompanies and to all the turns after that. Use it for context that should hold for the rest of the session.

*What happens if our model doesn't accept that event?*
Support depends on the session's primary model. When that model is unsupported, the API rejects the `system.message` event with `model_does_not_support_mid_conversation_system`, so confirm support for your chosen model before relying on the event.